A fund administrator notices two rows in a transaction export that look identical, yet he knows both could be real entries. He worries that an automated tidy-up might delete one, or put a value into a cell that was left empty on purpose.

The clean-data-xls skill, published in the financial-analysis plugin of Anthropic's anthropics/financial-services repository, puts that decision in front of him. It tells Claude to confirm with the user before destructive operations, and it names three examples:

- removing duplicates
- filling blanks
- overwriting originals

Detecting the repeated rows and empty cells is an earlier step in the skill's workflow, and the findings appear in a summary table of proposed fixes before anything changes. When Claude asks for confirmation, the administrator can check the two rows and decline the removal if both transactions belong in the file.